When a Claude Managed Agents session with a spending cap pauses and turns idle, the stop reason tells the client whether the cap was the cause. A session created in the Managed Agents beta with a `budget` of `"125"` cents, for example, halts new model requests once its running list cost (its usage priced at public list rates) reaches $1.25. The stop reason reported for hitting the cap is `budget_reached`.